Once `ant auth login` has stored an `org:admin` token in the `admin` profile, an SDK script calling Anthropic's Admin API still has to receive it. Two shell lines do this. The first removes `ANTHROPIC_BASE_URL` so that a proxy or gateway configured in it never sees the admin credential. The second prints the access token into `ANTHROPIC_AUTH_TOKEN`, which the SDK and CLI read. Because these tokens expire quickly, a 401 response is the signal to repeat the second line.

```bash
unset ANTHROPIC_BASE_URL
export ANTHROPIC_AUTH_TOKEN=$(ant auth print-credentials --profile admin --access-token)
```